**Which number do I change, `max_tokens` or the budget?**

*Claude API, extended thinking. I bumped `budget_tokens` to 12000 with `max_tokens` at 10000. The 400 begins:*

```text
`max_tokens` must be greater than `thinking.budget_tokens`.
```

Either one works. This `invalid_request_error` means the thinking budget is equal to or above `max_tokens`, so you can close the gap from whichever side suits you:

1. Raise `max_tokens` past 12000 and keep the budget you chose.
2. Lower `budget_tokens` below 10000, staying at or above the 1,024 minimum.

Because the budget sets the depth of thinking, the first option preserves the deeper thinking you were after. This error shows up only when interleaved thinking, where Claude thinks after tool results, isn't in effect for the request.